Within three days in December 2026, two Claude Platform features left beta, and each made a header unnecessary. The first was the Plugins API on December 14, 2026: clients could drop `ce-plugins-2026-09-01`, provided the request carried a valid `anthropic-version` header, and they then saw underscores in place of hyphens in `content_scan.reason` values. The second was OpenTelemetry export on December 16, 2026, after which the telemetry destinations API accepted requests without `telemetry-destinations-2026-08-11`.